Every night, a container is supposed to summarize the day's field reports for a crop-monitoring service by calling the Claude API through the `ant` CLI. On Amara's laptop the job works, because she signed in through her browser with `ant auth login`. Inside the container nobody is present to do that. She tried `--no-browser`, but it prints an authorize URL and still needs a person to paste the returned code back into the terminal.

Interactive sign-in is intended for local development and scripting on a developer's own machine. For CI, servers, and containers, the fit is Workload Identity Federation (WIF), which provides non-interactive authentication.

Once federation is set up for the job, Amara checks which credential source the CLI selected:

```bash
ant auth status
```

Federation is among the sources it reports, and the `(active)` row shows the winner. She shouldn't script against its exit status, since the command isn't a health check.